A developer building a tax-preparation assistant wants the everyday model to consult a second model on hard questions. Her first attempt goes through the ordinary messages call with no extra settings, and she wonders what she is missing.

The Claude API advisor tool fits this goal. It is a server-side tool that lets the request's model, called the executor, consult an advisor model named in the tool's own `model` field. Because the tool is in beta, the request has to opt in. In the Python SDK, she calls `client.beta.messages.create(...)` and passes the beta name:

```python
betas=["advisor-tool-2026-03-01"]
```

When she sends raw HTTP requests instead, the equivalent is a header:

```
anthropic-beta: advisor-tool-2026-03-01
```

Either route enables the same beta, and the identifier `advisor-tool-2026-03-01` is identical in both.